**Q: If I pass several tools in one Claude API request, can Claude call the wrong one?**

Yes, it can pick a different tool than you had in mind when `tool_choice` is `{"type": "auto"}` (the model chooses) and there is no well-written prompt. The Claude Cookbook "Tool choice" notebook (published May 15, 2024) showed this with two tools, `print_sentiment_scores` and `calculator`. The goal was sentiment analysis, and the input was "I love my cats! I had four and just adopted 2 more! Guess how many I have now?" The model, `claude-haiku-5-5`, treated it as a math question and asked for the calculator:

```
ToolUseBlock(id='toolu_01...', input={'num1': 4, 'num2': 2}, name='calculator', type='tool_use')
```

The notebook deliberately withheld a good prompt in that run to make the effect of forcing a specific tool easier to see.